With his configuration written and his scripts in place, Arjun thinks his Claude Code plugin is nearly ready for release. He asks what remains between a first draft and something others can use.

His plugin relies on hooks, the automations that run in response to Claude Code events. The hook-development skill in Anthropic's plugin-dev toolkit closes its nine-step implementation workflow with four steps:

- Validate the configuration with `scripts/validate-hook-schema.sh hooks/hooks.json`.
- Test the hooks with `scripts/test-hook.sh` before deployment.
- Test in Claude Code with `claude --debug`.
- Document the hooks in the plugin README.

The first step checks the structure and syntax of hooks.json, the second supplies sample input, and the third gives detailed logs from Claude Code itself. Arjun works through them in order and finishes by writing the README entry.